**I want to show agent activity live in a UI. Does Managed Agents have a real-time feed, and will the connection die if the agent goes quiet for a while?**

There is a real-time feed. Claude Managed Agents exposes it at `GET /v1/sessions/{id}/events/stream`, which delivers a session's events as Server-Sent Events (SSE) while they happen.

Quiet periods are accounted for in the design. This is a long-lived connection, and the server emits periodic heartbeats to keep it alive. Treat it as an ongoing feed instead of a request that gives one quick response. In the Python SDK, the method for this endpoint is `client.beta.sessions.events.stream()`.